**Team convention: kickoff events for scheduled runs on Claude Managed Agents**

Our nightly and weekly jobs run as Claude Managed Agents (beta) sessions. Each one opens with either `user.define_outcome`, which supplies a task and a rubric for graded iteration, or a plain `user.message`. Authors of new jobs apply the rules below.

**Rule 1: ask what the run leaves behind.** One deliverable, meaning an artifact, report, PR or dataset, calls for `user.define_outcome`. Conversation, or serving a stream of questions and requests, calls for `user.message`.

**Rule 2: record changes are not deliverables.** A run whose work is altering records in an outside system starts with `user.message`. The job that closes stale tickets falls here, as does the one that escalates overdue tickets and the one that files new ones.

**Rule 3: delivery does not reclassify a job.** The weekly usage report is posted to a channel when complete, and the inventory dataset is emailed. Both keep their outcomes, because the report and the dataset are what the runs produce.

**Rule 4: in mixed jobs the artifact wins.** The backlog job closes duplicate tickets and also writes a monthly backlog report. Since it yields an artifact, it keeps an outcome.

**Rule 5: recurring jobs share a rubric file.** Upload the Markdown a single time with `client.files.upload(...)`, then reference the file from every session:

```python
event = {
    "type": "user.define_outcome",
    "description": "Write this week's usage report",
    "rubric": {"type": "file", "file_id": rubric.id},
}
```

In this Python snippet, `rubric` is the object that the upload returned.